**My plan: wait for each workflow thread's final report event, then read its output from there. Will that work in Claude Managed Agents?**

No, because no event records the result that a run thread returned to the workflow, which is the program the primary thread's agent writes and the server runs. Code that waits for such an event has nothing to match.

Completion itself is observable. Watch the primary thread's stream, `/v1/sessions/{session_id}/events/stream`, for that thread's `session.thread_status_terminated` event, which tells you the thread is done. You can still list the thread's own events to investigate the agent's reasoning and tool calls, but the returned result isn't recorded among them either. Managed Agents, workflow runs included, is in beta.